"Won't reminders make every run slower and pricier?" asks the engineering manager of a team building a database schema assistant on Claude Fable 5.2. Users complain about long quiet periods during tool calls, but the budget is tight.

Anthropic measured this on multi-turn coding tasks. The harness (the code running the tool loop) counted consecutive steps with nothing for the user to read and, after several, appended this reminder following the latest tool results:

```text
The user hasn't heard from you in a while: say in a few words what you're doing, then continue.
```

In that testing, the longest silent stretch of Claude Fable 5.2 fell by roughly half, and neither tokens nor time rose noticeably.

The reminder is sent as a turn-scoped system message (`clear_at: "next_user_message"`, beta, `mid-conversation-system-clear-at-2026-08-21` header). It requires a platform with mid-conversation system messages, and each reminder must remain in `messages` afterward.